Ingrid runs the Model Context Protocol (MCP) server for a hotel chain's help desk. The booking policy matters in nearly every conversation, while old newsletters are nice to have at best. She had been rating documents from 1 to 10, with 1 as the top rank.

MCP specification 2026-07-28 defines the `priority` annotation for a resource's importance, on a different scale. It is a number from 0.0 to 1.0. A value of 1 means "most important" (effectively required), and 0 means "least important" (entirely optional).

```json
"annotations": { "priority": 1.0 }
```

That value suits the booking policy, the newsletters belong near 0, and a fraction such as 0.8 sits in between. The annotation is optional and is a hint, which clients can use to prioritize the resources they include in context.